When checking a GitHub Actions setup for Workload Identity Federation with the Claude API, the prefix `sk-ant-oat01-` is the thing to look for. An exchange of GitHub's OIDC token that succeeds gives back a string beginning with that prefix in the `access_token` field. Alongside it comes a number of seconds for the token's expiry, in the field `expires_in`.